Daniel Charles has just installed SonarSource's SonarQube plugin for Claude and is looking at his terminal, unsure what comes next. Installation alone does not finish the job. The next step is to run the plugin's setup command:

```
/sonarqube:integrate
```

This command walks him through three parts of setup: installing the SonarQube CLI, authenticating, and wiring up the plugin's MCP Server and hooks. He also needs a SonarQube instance, whether SonarQube Server, SonarQube Cloud or Community Build, since the plugin requires one. When the walkthrough is done, Daniel can start checking quality gates with slash commands or asking Claude about issues in his code in ordinary language.